Four steps are enough to reach a working Claude Managed Agents setup: define an agent, pick an environment for it to run in, start a session, and send a `user.define_outcome` event. Because technical founders are able to work with curl, the `ant` command-line tool or the SDK themselves, a guided flow should show those tools openly instead of concealing them. Both points are made in the design notes for the launch-your-agent skill, found in cma-primitives.md in the anthropics/launch-your-agent repository.